**Does Cloverleaf for Claude Fit Your Team? A Decision Guide**

**Do you want to understand how you and your colleagues work together?**
That is the purpose given in the Cloverleaf listing in the Claude marketplace. The integration brings Cloverleaf's personality insights into Claude, and Cloverleaf presents the coaching as based on real assessment data instead of generic advice.

**Has your team already taken personality or strengths assessments?**
Cloverleaf works from assessments that a team has already completed. DISC, 16 Types, Enneagram and Motivating Values are among them. If your team has such results in Cloverleaf, the integration converts them into coaching that you can use in the moment without leaving Claude.

**What is the guidance based on?**
Cloverleaf's answer is validated assessment data, which it contrasts with stereotypes. This is a claim that Cloverleaf makes about its own Claude integration, listed among its key features.

**Will connecting show you more than Cloverleaf already does?**
It will not, according to the Cloverleaf listing. The integration is permission-scoped, which means that the only people and insights surfaced in Claude are those you are already allowed to see in Cloverleaf. Someone hoping to view a colleague's insights that are closed to them in Cloverleaf would not gain that access by connecting.

**Are your conversations kept?**
The Cloverleaf listing states that no conversation content is stored.